The team behind a factory scheduling application is happy with C++, but its code is still on C++11, and the lead developer can no longer upgrade several dependencies. She wants to know what kind of project fixing this would be.

Anthropic's guide "How to prepare for AI-driven code modernization projects" (September 2026) names three modernization types, determined by the desired end state: uplift, transform and reimagine. Her case is an uplift, a same-stack version bump such as C++11 to C++20. The guide says to choose an uplift when the stack is fine but the version has fallen behind, with end-of-life runtimes, unpatched security issues, or dependencies that can no longer be upgraded. The target, meaning the end state of the modernization, is a runtime version and package set, so those are the two things she needs to define.